**Q: Doesn't `session.status_idle` always mean the Claude Managed Agents task is complete? My `ant` loop breaks on it, yet the job that needed tool approval never ran.**

Idle doesn't always mean finished. A shell loop over `ant beta:sessions:events stream` that breaks on status events stops at `session.status_terminated` or at the first `session.status_idle`, whatever the reason for the idle. One such reason is `stop_reason.type: requires_action`, where the session is waiting on you, for example with a tool call paused for approval.

Answer the paused call by attaching a terminal with the Anthropic CLI's beta command:

```sh
ant beta:sessions connect "$SID"
```

The input line shows **Allow tool call?** with **Yes**, **No**, and **No, and tell the agent why**. The terminal view needs an interactive terminal. Ctrl+C detaches, and the session keeps running.